A sailing club volunteer wants Claude to fetch hourly weather through a Python function. The location must always be given, but the number of hours may be omitted, in which case he wants twelve.

The Python Agent SDK's `tool()` decorator handles this with a TypedDict class as the input schema. Marking `hours` as `NotRequired` leaves it out of `required`, and the function supplies the fallback with `args.get("hours", 12)`:

```python
from typing import Annotated, Any, NotRequired, TypedDict
from claude_agent_sdk import tool


class ForecastArgs(TypedDict):
    latitude: Annotated[float, "Latitude coordinate"]
    hours: NotRequired[Annotated[int, "How many hours of forecast to return"]]


@tool("get_forecast", "Get the hourly forecast for a location", ForecastArgs)
async def get_forecast(args: dict[str, Any]) -> dict[str, Any]:
    hours = args.get("hours", 12)
    return {"content": [{"type": "text", "text": f"{hours}-hour forecast for {args['latitude']}"}]}
```

The function is async, receives its inputs as a dict, and returns a dict whose `content` list holds a text item. These imports suit Python 3.11 and later. On Python 3.10, `TypedDict` and `NotRequired` come from `typing_extensions`.